# Review: a team cheat sheet for Claude Code agent view

A teammate submitted these notes on agent view, the research-preview screen for background sessions that `claude agents` opens.

```text
1. Launch: claude agents --permission-mode <mode>, then /resume login
2. Find a merged result: n:merged
3. Ctrl+Enter starts and opens a session
4. Esc always quits; Ctrl+D quits
5. Rebind Ctrl+G in the Agents context
```

**Line 1 fails twice.** `/resume` answers `isn't available in agent view` when given an id or search term, and also when the view was opened with a flag such as `--permission-mode` or `--settings`, scoped with `--cwd`, or started with `--safe-mode`. Run `claude agents` without the flag and type `/resume` alone.

**Line 2 uses the wrong filter.** `n:<text>` looks at a session's name and first prompt, needs v2.1.287 or later, and is the filter behind `Ctrl+F`. Results are searched with `o:merged`, and a bare `o:` lists all sessions that have reported a result.

**Line 3 needs its condition.** It holds only where the `?` overlay lists `ctrl+enter to start and open`. Please add the keys for existing rows: `Enter` or `→` attaches, `Space` toggles the peek panel, and `Alt+1` to `Alt+9` attach to session 1–9 in the focused session's directory.

**Line 4 overstates both keys.** `Esc` may close the peek panel or clear the input (two presses for a prompt on v2.1.323 or later), and after backgrounding a session with `←` the last `Esc` returns to that conversation. `Ctrl+D` deletes the character after the cursor, and it exits only when pressed twice on an empty input on v2.1.311 or later. Double `Ctrl+C` also exits.

**Line 5 names the wrong context.** Shortcuts with an `Agents` action follow `keybindings.json`, but `Ctrl+G` follows `chat:externalEditor` in the `Chat` context.